The Claude Platform quickstart runs in three stages. It begins with a Claude Console account, which you create (or sign in to) at https://platform.claude.com/. Authentication comes second, and there are two routes: sign in through `ant`, the command-line interface (CLI) for the Claude API, or create an API key. The last stage is a single request to Claude, made with cURL, with the `ant` CLI, or from a short program built on an Anthropic SDK. At the end you have asked Claude one question and received its answer.